**Pointing `ant` at a Google Cloud project and checking it**

With Google Application Default Credentials already set up, Yuki still has to tell the `ant` CLI which project and workspace her seed-catalog search tool should use, and she wants proof that the CLI took them.

For Claude Models on Google Cloud (Anthropic managed), the two IDs go in as flags, `--google-cloud-project` and `--google-cloud-workspace-id`, or as environment variables:

```bash
export ANTHROPIC_GOOGLE_CLOUD_PROJECT="your-project-id"
export ANTHROPIC_GOOGLE_CLOUD_WORKSPACE_ID="your-workspace-id"
ant auth status
```

The check passes when the `Google Cloud` row in the output is marked `(active)`. If she chooses flags, she passes the same ones to the status command:

```bash
ant auth status \
  --google-cloud-project "your-project-id" \
  --google-cloud-workspace-id "your-workspace-id"
```

Should a different row be active, she looks for a competing setting. An API key, an authentication token, a configuration profile, or Anthropic's federation variables can take precedence over the Google Cloud settings.